**Q: I'm about to publish my first Claude Code slash command in a plugin. Is there a suggested way to ask people what they thought of it after it runs?**

Yes. The `marketplace-considerations.md` reference in the command-development skill (plugin-dev plugin, anthropics/claude-plugins-official repository) suggests closing a distributed command with a short feedback prompt placed after the results. Its template asks "How was your experience?" and offers four ratings:

```markdown
Rate this command:
- 👍 Helpful
- 👎 Not helpful
- 🐛 Found a bug
- 💡 Have a suggestion

Reply with an emoji or:
- /command feedback
```

Users answer with one of the emoji or run the feedback subcommand. `/command feedback` is a placeholder in the template, with `/command` standing in for your own command's name.